**Q: What values does the claude-agent-sdk-python publish workflow ask for when I kick it off?**

Two. The release workflow of the Claude Agent SDK for Python, `.github/workflows/publish.yml`, is triggered manually from the GitHub Actions tab and takes these inputs:

- `version` is the package version to publish, for example `0.1.5`.
- `claude_code_version` is the version of the Claude Code CLI to bundle in the package, for example `2.0.0` or `latest`.

The second input exists because the SDK ships with the Claude Code CLI inside it. You can name an exact CLI version such as `2.0.0`, or enter `latest` in place of a number.